Rahel maintains a mobile app's backend and runs Claude Code cloud sessions in an environment with **Limited** network access, which reaches package registries and other allowlisted domains. She has just stored a key for her maps provider and assumes she must also loosen the network setting before Claude can call it.

She can leave the setting alone. A network secret, the key that Anthropic's agent proxy attaches to requests, lists the hosts it applies to, and sessions can reach those hosts even when the environment's network access level wouldn't otherwise allow them.

Two exceptions apply. Hosts that never get a secret, such as GitHub, `api.anthropic.com`, public package registries like `pypi.org`, and some CDNs, gain no access this way. And in an organization with the unified HIPAA configuration applied, an Owner has to allow the host first.